**External Storage, defined**

In the Claude Admin API, External Storage is the name for the record Anthropic keeps about a customer's bucket. It belongs to customer-owned storage, the part of Enterprise Frontier Safeguards (EFS, in beta) that keeps a workspace's Sealed Safety Data in the customer's own cloud account. Registering an Amazon S3 bucket through the Admin API produces this record and tells Anthropic which bucket you intend to use. The record and the bucket are separate things: the bucket is a resource in your AWS account, while the External Storage describes it to Anthropic.